**Q: Which year's codes does Claude's ICD-10 connector use, and what dates are they good for?**

Claude's ICD-10 connector serves the fiscal year (FY) 2026 release of ICD-10-CM diagnosis codes and ICD-10-PCS procedure codes. That release became effective on October 1, 2025, and it applies to patient encounters and discharges through September 30, 2026. It brought over 550 changes to the diagnosis codes: 487 were added, 28 were deleted, and 38 were revised. The code sets are updated annually, so compare the date of the encounter or discharge you are coding with that window when you rely on the connector's results.